`Attachment.ref`, when it holds a path relative to the flow root, is handled according to file size at build time of a hillclimb eval report (claude-api skill, state schema v2). A file under 2 MB is inlined as a `data:` URI. A larger file is left out of the inlining and is presented as a download chip instead. `Attachment` is the schema's type for artifacts displayed in the transcript view of `report.html`.